**One cart per session: the cardinality problem in MCP**

A Model Context Protocol (MCP) server that scopes application state to a session gives the model exactly one copy of that state. SEP-2567, "Sessionless MCP via Explicit State Handles" (Final, Standards Track, created 2026-03-11), calls this a cardinality of exactly one per session. The model gets one cart, one browser, or one of whatever the server ties to the session. It cannot have two, and it cannot have zero.

The limit shows when two pieces of state need different scopes. Picture an orchestrator, an agent that spawns subagents, sending several subagents to research products to buy. They are collaborating on one order, so they should add to the same cart. They are also browsing different sites in parallel, so each needs its own browser state.

| Session model | Cart (want: shared) | Browser (want: isolated) |
| - | - | - |
| Subagents share the parent's session | shared | shared, so it gets clobbered |
| Subagents get their own sessions | isolated | isolated |

Each row gets one column wrong, so no session boundary satisfies both needs.

The proposal's answer is to drop sessions. It removes the `Mcp-Session-Id` header and deletes the spec language on session lifecycle and session-scoped behavior, leaving the protocol sessionless at every layer. State is named by explicit IDs instead. The orchestrator calls `create_basket()` once and passes the `basket_id` to every subagent, and each subagent calls `create_browser()` for its own `browser_id`. The model then chooses sharing or isolation for each piece of state.

SEP-2567 is preserved as a historical record of the accepted design, and the current MCP specification holds the authoritative requirements.